Red underlines fill the editor of a developer converting a crossword-hint app so that it stops waiting on Claude's replies. She has been guessing at package names, and she also wonders whether her API key setup will have to be rewritten.

In the Anthropic Java SDK, the asynchronous client involves two classes in two packages: `AnthropicClientAsync` sits in `com.anthropic.client`, and `AnthropicOkHttpClientAsync`, which builds it, sits in `com.anthropic.client.okhttp`.

```java
import com.anthropic.client.AnthropicClientAsync;
import com.anthropic.client.okhttp.AnthropicOkHttpClientAsync;

AnthropicClientAsync client = AnthropicOkHttpClientAsync.fromEnv();
```

Her configuration carries over, because the asynchronous client supports the same options as the default synchronous one. What changes is the return type: most methods, though not all, give back a `CompletableFuture`. A call to `client.messages().create(params)` therefore yields `CompletableFuture<Message>` where the synchronous client yields `Message`, and the variables that receive hints need that new type.